**Ten runs, ten separate ceilings**

Total spend across a deployment's runs can exceed the figure you configured, because that figure is never a running total. If a Claude Managed Agents (beta) deployment starts ten sessions, each receives its own copy of the cap at start time. Raising the number later helps only future runs, while a session in progress keeps the copy it received. This is how the deployment budget works: it limits each started session individually.